**OAuth and per-person permissions**

OAuth lets each person sign in to an MCP server with their own account, and Claude then sends an access token that identifies that person. The MCP server's own code decides what each person is allowed to see or change. A successful sign-in isn't proof that someone is staff, because many identity providers, the services that manage users' accounts, let anyone sign up. A staff-only MCP server that uses OAuth must therefore check that each person belongs to a staff group.